**Which Claude Fable and Claude Mythos models tokenize text the same way?**

*I assumed the two families, and maybe each point release, had their own tokenizers.*

These six share a single one: Claude Fable 5, Claude Fable 5.1, Claude Fable 5.2, Claude Mythos 5, Claude Mythos 5.1 and Claude Mythos 5.2. All of them use the tokenizer (the component that turns text into tokens) introduced with Claude Opus 4.7, so a prompt counted on Claude Mythos 5 gives the same number on Claude Fable 5.2. The gap to watch is with models before Claude Opus 4.7. Against those, the same prompt counts roughly 30 percent higher on any of the six. That percentage is approximate, and the exact increase depends on the content, so check real prompts with the token counting endpoint, `messages/count_tokens`.